**Q: I've run enterprise accounts for years and I'm wary of adding another tool. What does Draup itself say people use Draup for Sales for day to day?**

Draup's listing in the Claude marketplace gives five typical uses for Draup for Sales. The first is preparing for a meeting in minutes, and the second is finding the right decision makers. The third is spotting why-now triggers. The fourth is mapping incumbents, the vendors already in place, before a displacement play, which is an attempt to replace one of them. The fifth is prioritizing a territory. These are Draup's own descriptions of how sellers and account teams use the plugin, which answers questions about accounts and industries from Draup's proprietary data.